Inventory and pricing run as separate MCP servers at a bicycle-parts shop, and the developer was sketching a custom reverse proxy so that Claude could address each one by name.

The Anthropic Helm chart for MCP tunnels on Claude Platform (research preview, access by request) already maps names to servers. Under `gateway.config.routes` in `values.yaml`, every upstream MCP server gets one entry pairing a name with a URL:

```yaml
gateway:
  config:
    routes:
      inventory: http://inventory-mcp.internal:8080
      pricing: http://pricing-mcp.internal:8080
```

Each name becomes the leading part of a hostname, so Claude reaches these servers at `inventory.<your-tunnel-domain>` and `pricing.<your-tunnel-domain>`. A route doesn't start a server: both must already be running and reachable from the cluster at the addresses written there.